**What card does Claude Duet actually use at checkout? Could it be reused somewhere else later?**

When Claude Duet pays with Link, Stripe's digital wallet, it uses a one-time card. That card is scoped to the merchant and to the amount, and it only works for that one purchase, so it can't be used for a different order afterward. Each purchase uses its own one-time card, and Claude Duet can't pay with Link until you approve the amount in the Link app. Link is offered only in Claude Duet, a research preview for Pro and Max plans in the US, and it requires a US payment method.